Darnell manages a customer support department and is an owner of his company's Claude Team organization. He rolled out a workflow for drafting refund replies, and he wants Claude to reach for it without agents asking by name. The summary he typed for it reads only "Support stuff."

The workflow is a provisioned skill, meaning one that an owner distributes to the organization on a Team or Enterprise plan, and that summary is its description. A skill's description helps Claude determine when to use the skill automatically, so two vague words give Claude little to go on.

Owners should write a clear description that accurately reflects what the skill does. For Darnell's case, that could be "Drafts replies to customer refund requests in the company's support tone." When an owner chooses "Create a skill" in **Organization settings > Plugins & skills**, the modal asks for this description along with the name.